Ravi's platform team runs a remote MCP server that offers skills alongside its tools. Designers at the company connect to it in Claude Desktop, but Claude doesn't use those skills, so Ravi has been sending people the instructions to paste in.

The switch he is missing is `skillsEnabled`. Claude Desktop v20.24353.0 (2027-01-05) added it to remote `managedMcpServers` entries for third-party (3P) deployments, and it is off by default. Once it is turned on in the server's entry, Claude Opus 4.8 and models released after it can use the skills that the server offers.

An administrator should turn it on only for trusted servers, because skills can run code and the server can change them at any time. Ravi's team operates this server, so it knows who can edit them.